**First time doing this: what do I actually click to send my plugin to two colleagues in Claude?**

These steps work on a Team or Enterprise plan, for a plugin you created or uploaded:

1. In claude.ai or the Claude desktop app, open the plugin from your plugins list at https://claude.ai/customize/plugins/yours.
2. Select **Share** at the top of the plugin's page. The same **Share** item is in the plugin's menu in your plugins list.
3. Add each colleague by name or email address.
4. Confirm the share.

Each person you named then gets the plugin in their own list of plugins.